**Q: I figured every level under `sources` on the Claude Tag Slack channel resource would give me some kind of ID, but I can't find one for `default` or `slack_default`. Shouldn't all six have one?**

No, only four of the six do. In the Anthropic Terraform provider's `anthropic_beta_claude_tag_slack_channel` resource, `sources.enabled`, `sources.environment_id` and `sources.guest_policy` report the settings level each setting comes from. Under all three, `default` and `slack_default` are nested objects with no documented attributes, so there is no identifier for you to read from them.

The remaining levels are the ones that carry identifiers. `slack_channel` and `slack_parent_channel` hold a `slack_channel_id`, `slack_workspace` holds a `slack_workspace_id`, and `slack_grid_channel` holds a nested `slack` object with Slack's own `channel_id` and `workspace_id`.